Eleven tools on one Claude marketplace listing concern tasks, the workspace and projects: `get_task`, `cancel_task`, `list_workspace`, `get_workspace_file`, `commit_workspace`, `list_projects`, `get_project`, `list_project_assets`, `get_project_asset`, `list_versions` and `finish_project`. Four more on the same listing are `get_view_url`, `get_export_url`, `get_pricing` and `get_chat_history`. These fifteen tools are part of the AI Producer by OpusClip connector for editing videos with AI.